**Q: We got the Claude Tag gateway sample working in testing and my team wants to ship it. What's left to do?**

The README of anthropics/claude-tag-wif-gateway-sample gives a minimum list for production:

- Terminate TLS in front of the gateway.
- Add rate limiting.
- Ship the authorization log somewhere you can search it.
- Set the key age limit (`MAX_KEY_AGE_SECONDS`, how long fetched signing keys stay trusted) to suit your risk.
- Pin your container base image by digest.
- Consider hash-pinned dependency installs.
- Run your own security review.

Dependencies are already pinned exactly in `requirements.txt`. For hash pinning, `requirements.lock.txt` pins the full dependency tree with hashes:

```bash
pip install --require-hashes -r requirements.lock.txt
```